# A long dictation in Claude Code, followed from start to send

Omar uses tap mode in the Claude Code CLI, where a tap of `Space` starts voice dictation and a second tap sends the prompt. He is talking through a migration plan.

A few minutes in, he goes quiet to read a file. A tap-mode recording ends on its own after 60 seconds with no recognized words, and the footer now includes `dictation stopped after 1m with no new words`. Had he been speaking during that minute, the fixes for `No speech detected` would be the thing to try. His words sit in the prompt unsent, and `Enter` would send them.

He has more to say and hasn't edited the text, so he can resume. He places the cursor at the end of the words and taps `Space`. Later in the session the other automatic limit, 10 minutes total, ends a recording with `dictation stopped at its 10m limit`. The text is again kept and not sent.

Omar resumes once more, adds "and update the changelog", and taps to stop. Because he added at least three words, Claude Code sends all of the text.

On his next prompt he types a correction while still recording. Editing the prompt stops a recording, as sending it does, and the footer shows `dictation stopped: the prompt changed`. Edited words can't be added to by resuming. To dictate again, he has to send or clear the prompt first.